**Design Note: Dependent Tool Steps and the Case for Programmatic Tool Calling**

**Context.** An agent on the Claude API must review travel spending using tools like those in the Claude Cookbook tutorial on Programmatic Tool Calling (PTC), published November 24, 2025 for the Anthropic Python SDK. One mock tool, `get_expenses`, returns an employee's line items for a quarter. Another, `get_custom_budget`, checks for a custom travel budget that replaces the standard $5,000 quarterly limit.

**Observed behavior under regular tool calling.** In the tutorial's run, `claude-sonnet-4-6` first received expenses for eight engineers. It then requested budget checks for six: ENG001, ENG003, ENG005, ENG006, ENG007 and ENG008. Each request appeared as a tool use block showing four things: the tool name, the caller, a unique ID with the prefix `toolu_`, and a JSON input. The inputs differed by tool. An expense request carried:

```json
{"employee_id": "ENG001", "quarter": "Q3"}
```

A budget request carried:

```json
{"user_id": "ENG001"}
```

The stages ran in sequence through the model. Expense retrieval, budget checks and the written analysis each needed their own API response, and the raw expense data entered the model's context as input tokens along the way.

**Alternative.** Under PTC, Claude writes code that calls tools programmatically within the Code Execution environment. The model is no longer consulted for each tool invocation, which cuts end-to-end latency when there are multiple calls. The code can also remove irrelevant data before anything reaches the context window.

**Assessment.** PTC suits this workload, because the API requires multiple invocations and returns large results. The case is stronger when the API belongs to a third party and cannot be modified directly, since the filtering can happen in Claude's code instead.